Copying a request template from another service left the builder of a dog-grooming appointment reminder unsure where the Claude secret belongs: in the URL, in the body or in a header. For raw HTTP requests to the Claude API, it belongs in the `x-api-key` header. The cURL setup puts the key in an environment variable first:

```bash
export ANTHROPIC_API_KEY="your-api-key"
```

Every call then passes that variable in the header:

```bash
curl https://api.anthropic.com/v1/messages \
  -H "Content-Type: application/json" \
  -H "x-api-key: $ANTHROPIC_API_KEY" \
  -H "anthropic-version: 2026-10-21" \
  -d '{"model":"claude-opus-5-6","max_tokens":16000,"messages":[{"role":"user","content":"Write a friendly grooming reminder for a poodle named Biscuit."}]}'
```

The header name is `x-api-key` and the variable name is `ANTHROPIC_API_KEY`. The double quotes around the header let the shell substitute the key's value, so the reminder script itself never has to contain the key's text.